Two Claude API requests can take about the same time to finish and still feel very different to a person watching, if one shows something early and the other shows nothing until the end. That difference is what streaming and the thinking display setting target. Neither is meant to change the model's capabilities, and neither does much to the real duration compared with the felt one. Among latency changes they are grouped, together with caching, under request and display settings.